The analytical flow in Claude Academy's AI Fluency for Creative Work course is a sequence for deciding how AI is used in creative work. It has three stages in order: articulating your practice, analyzing your work using what the course calls the lenses, and applying Delegation and Diligence. The flow does not produce one verdict for everything; different pieces of work land at different outcomes.